**Throwaway sandboxes and memory: what goes in the image?**

I'm building the image for a sandbox-per-session setup with self-hosted Claude Managed Agents. My instinct from years of container work is to mount a host volume so that memories outlive the sandbox.

**Answer:** You can skip that mount. The memory store holds the lasting copy of every memory, so the memory directories don't have to be bind-mounted to the host. Your worker downloads each attached store into the sandbox and syncs the agent's changes back to it. The image does need a writable `/mnt/memory`. Include only that parent directory: the worker creates the per-store directories beneath it and fails the work item if one already exists. Memory stores in self-hosted sandboxes are in beta on the Claude API.